An IT helpdesk technician, Aisha, has been adding a tag for Claude under every new request in her company's Slack help channel, because employees forget to do it themselves.

Claude Tag can remove that chore. The channel's **How Claude participates** setting has an option named **Start a thread session for every top-level message**. With it selected, Claude opens a working session in a thread beneath a workspace member's new top-level message, tagged or untagged. A working session is what Claude uses when a request calls for investigation, tools, or a longer exchange, and the work is posted in that thread. The option's name is broader than its behavior: some messages don't start a session. It also concerns new top-level messages from workspace members, so Aisha should expect to tag Claude herself now and then.